Before open-sourcing her Claude Code plugin for knitting-pattern math, Elena wants strangers to see what it does, who wrote it, where the code lives and how it's licensed.

The manifest at `.claude-plugin/plugin.json` has descriptive fields for each of these. `description` briefly explains what the plugin provides. `author` is an object whose `name` is required, with optional `email` and `url`. `homepage` is a documentation URL and must parse as a URL, whereas `repository`, the source repository URL, isn't validated. `license` takes an SPDX identifier such as `MIT` or `Apache-2.0`, and `keywords` is an array of discovery tags.

```json
{
  "name": "stitch-math",
  "description": "Stitch and yarn calculations",
  "author": { "name": "Elena", "url": "https://example.com" },
  "homepage": "https://example.com/docs/stitch-math",
  "repository": "https://github.com/example/stitch-math",
  "license": "MIT",
  "keywords": ["knitting", "math"]
}
```

`claude plugin validate` warns when `description` or `author` is missing.